**Worked example: following one cost code through Claude Enterprise**

Suppose a user at a Claude Enterprise organization does three pieces of work that all belong under the cost code CC-1042, the sample value that Anthropic used when it announced the beta of tags on chats and sessions on December 11, 2026. The work consists of one chat, one Claude Code session and one Cowork task. Assume that the organization is eligible for the beta and that an Owner has already turned on tagging for chats and sessions.

Before the beta, the user could not have tagged any of the three directly, because only projects could take tags. Under the beta, each of them can carry the cost code.

For the chat, the user opens the + menu in the message box, chooses Tags, and picks CC-1042 from the Cost code list. The other way to start is to type `/tags` and then pick the value. By one of these two routes, the user gives the Claude Code session and the Cowork task the same code.

An admin then wants to know what the CC-1042 work cost. The place to look is the Spend by tag page, where admins see the spend for tagged work by tag.

| | Before the beta | In the beta |
|---|---|---|
| Projects | Could take tags | Can take tags |
| Chats | Could not | Can |
| Claude Code sessions | Could not | Can |
| Cowork tasks | Could not | Can |